# Span events in Claude Managed Agents sessions on Amazon Bedrock

A span is a piece of work that a session's event history marks with a start event and an end event. Claude Managed Agents on Amazon Bedrock (beta) records spans for model requests and for outcome evaluation.

## Model requests

`span.model_request_start` is emitted when the agent initiates a model request, and `span.model_request_end` follows when the request completes. The end event points back to its partner through `model_request_start_id`. It also reports `is_error`, a boolean or null, and `model_usage`, the token usage for that single request.

## Outcome evaluation cycles

In an evaluation cycle, a grader checks the deliverables against criteria. The cycle opens with `span.outcome_evaluation_start` and closes with `span.outcome_evaluation_end`. In between, the service emits a periodic heartbeat, `BetaManagedAgentsSpanOutcomeEvaluationOngoingEvent`, so that a reader can tell an evaluation that is actively running from one that is stuck.

The end event carries these fields:

- `result` is the verdict.
- `explanation` is a human-readable reason. For `needs_revision`, it describes which criteria failed and why.
- `iteration` is the revision cycle, counted from 0 and matching the start event.
- `outcome_id` is the `outc_` ID of the outcome being evaluated.
- `outcome_evaluation_start_id` is the id of the matching start event.
- `usage` is aggregate token usage.

The verdict determines whether more cycles come. `needs_revision` says the criteria were not met, and another cycle follows. The other four verdicts, `satisfied`, `max_iterations_reached`, `failed` and `interrupted`, are terminal.

The two usage fields differ in scope. `model_usage` covers one model request, whereas `usage` sums tokens across all grader model requests within the cycle.